`requestOptions` appears twice in the Anthropic PHP SDK's client-side refusal fallback, the mechanism that retries refused `->beta->messages` calls on providers without server-side support. The client receives the middleware, and each conversation supplies its state object:

```php
// given to the client
requestOptions: ['middleware' => [new RefusalFallbackMiddleware([['model' => 'claude-opus-4-8']])]]

// passed for a conversation, where $state = new BetaFallbackState()
requestOptions: ['fallbackState' => $state]
```

Both classes come from `Anthropic\Lib\Middleware`. The fallback model must be written as the provider's own model ID. `MantleClient` and `Foundry\Client` need a hand-written retry instead.